**I haven't hooked up anything yet, no Notion, no Drive, nothing. What will Brand Voice discovery do if I try it anyway?**

With zero platforms connected, the discover-brand skill of Tribe AI's Brand Voice plugin for Claude Cowork tells Claude to inform you of two things: which platforms the plugin supports, and how to connect them. This is one of the skill's error-handling rules. Brand discovery works by searching connected enterprise platforms for brand materials, and the skill names Notion, Confluence, Google Drive, Box, Microsoft 365, Figma, Gong, Granola and Slack as the ones it searches. Without any connection there is nothing to search, so Claude's instruction is to explain the supported options and the way to set them up.